**Our Claude Tag sessions log `off reason=set_by_server` on our self-hosted runners. I assume we misconfigured the proxy and need to rework it?**

Check one thing before touching the proxy: whether Anthropic has turned auto mode's server-side classifier review on for your organization's Claude Tag sessions. If it hasn't, those sessions can run without the review, and the `auto mode server check` line in the runner's log can show `off reason=anthropic` or `off reason=set_by_server`. In that situation, leave your setup as it is.

The exception is narrow: it covers only those two reasons, only for Claude Tag sessions where the review isn't turned on. Otherwise, test again later and report an issue with the session's ID if the reason repeats. Claude Code self-hosted environments are in public beta on Team and Enterprise plans; the check needs v2.1.341 or later on runner and session.